**Q: Why does `/claim-chart` want my state and court?**

The governing rules vary by place, so the `/claim-chart` skill in claude-for-legal's litigation-legal plugin asks for jurisdiction and forum and tells Claude to flag which authority controls. Pattern jury instructions differ: California uses CACI, New York uses NYPJI, the federal circuits have their own pattern charges, and there are state-specific variations. In patent mode, the Patent Local Rules differ among N.D. Cal., E.D. Tex., D. Del., the ITC and the PTAB. The intake question covers both the state and the court.